`401 authentication_error` may be returned to a Linked billing request (Claude Platform OAuth, beta) that carries the access token of a connection that has ended. Connections end when you remove the test user who approved them. New requests billing those organizations are refused with `user_profile_billing_not_authorized`, but one sent with an ended connection's token can get the 401 instead, so the app can see either error after a removal.